**The customer's security lead would rather not manage another key. Does that stall our Enterprise Frontier Safeguards setup?**

No. When you set up Enterprise Frontier Safeguards (EFS) on Claude Platform for a customer who holds their own Amazon S3 or Google Cloud Storage bucket, both customer key steps are optional: sending the key setup instructions, and adding the key that they create. You can go from connecting the bucket straight to creating the linked workspace.

If they do want one, explain two limits. The customer's key is separate from the bucket's key, and it protects only data written after the customer's key takes effect. During the beta, talk to your Anthropic account team before you attach a customer's bucket or register their key.